Sizing an output limit by the expected length of the answer alone leaves something out on Claude Sonnet 5.5. The model's thinking draws on the same allowance, whether or not that thinking content comes back in the response, so the budget has to fit the reasoning plus the reply. The field that holds this limit is `max_tokens` in the Messages API. C# and Go developers write it as `MaxTokens`, and Java and PHP developers write it as `maxTokens`.